Halima runs a research pipeline for a market analysis team and wants to pick up an earlier job later. She has been keeping handwritten notes of job names, which give her nothing to pass back to the system.

In the TypeScript Agent SDK, the `Workflow` tool's output, `WorkflowOutput`, supplies the handle she needs. Its `runId` field is the workflow run identifier, and passing that value as `resumeFromRunId` on a later `Workflow` invocation resumes the run. There is one exception. When `status` is `"remote_launched"`, meaning the run went to a cloud session, `runId` is absent. The resume handle for such a run is the cloud session URL, found in `sessionUrl`.

Her code can store whichever applies:

```typescript
function resumeHandle(out: WorkflowOutput): string | undefined {
  return out.status === "remote_launched" ? out.sessionUrl : out.runId;
}
```